**Q: Can a tool I define in a message be deferred? Should I define all my deferred tools that way?**

Yes to the first, no to the second. With the Claude API beta `inline-tools-2026-09-15`, a tool added by value, through a `tool_addition` block in an appended `role: "system"` message, may be deferred. Put `defer_loading: true` inside its `definition`, next to the name, description and `input_schema`.

Choose the route by when you learn about the tool. If you already know it when you make the first request, declare it in the `tools` array with `defer_loading: true`, then show it later by reference. Definition by value suits a tool that is new later on, or one whose description or schema has changed.